**Q: I put together reports for our legal team, and part of that is tracking the requests that come in to them. Does connecting SpotDraft to Claude help with that side, or is it all about individual contracts?**

The SpotDraft plugin reaches beyond individual contracts in two ways that fit your work. First, according to its listing in the Claude marketplace, Claude can query legal intake requests and tasks. Second, Claude can run analytics queries against your contract data for reporting. The plugin's tool list includes `get_legal_intakes` and `get_legal_intake_by_id` for legal intake, and it has a tool named `get_analytics_catalog`. These abilities sit alongside the contract features the listing describes, such as searching and filtering the whole contract repository and pulling up version history.